**Q: I can see that somebody in our organization wants a particular directory connector, but I'd like to know who. How do I get the names behind a connector request in the Claude API?**

Call List Connector Request Requesters, which is part of the beta Claude API:

```
GET /v1/organizations/connector_requests/{directory_connector_id}/requesters
```

This endpoint lists the members who asked for one directory connector, identified by `{directory_connector_id}` in the path. The list has one entry per request, and the entries are ordered newest first, so the most recent request for that directory connector appears at the top.